**Q: I'm scripting our workload identity federation setup against Anthropic's API. Which calls make a new federation rule, show me all the existing ones, and pull up a specific one?**

Those are three endpoints in Anthropic's beta Organization API. Create Federation Rule makes a rule, List Federation Rules lists them, and Get Federation Rule returns one by its ID:

```
POST /v1/organizations/federation_rules
GET /v1/organizations/federation_rules
GET /v1/organizations/federation_rules/{federation_rule_id}
```

Your script needs the right credential for all three, including the two reads. They require an OAuth access token with the `org:admin` scope rather than an Admin API key, which they do not accept. The token comes from `ant auth login --scope org:admin` or from a workload identity federation rule.